The NumbersGame Ramp plugin for Claude gets access to a client's Ramp business through that client's own Ramp admin. The admin approves read-only access on Ramp's own consent screen, and this approval is given for each client. The accounting firm using the plugin can disconnect the access at any time, according to the Claude marketplace listing.